# From Debatable Demand to Counter-Response: The Sequence

This timeline follows a demand letter with at least debatable merit through the later steps of the `/demand-received` skill, part of the litigation-legal plugin in Anthropic's claude-for-legal repository.

**Step 4, response options.** Option A, a substantive response, matches a demand that has merit or is at least debatable, because a reasoned reply protects the record. Its cost is that the company takes a position in writing. Its next step is `/demand-intake`, with fields pre-populated for a counter-response letter.

**Step 5, deadline triage.** Claude is told to note the sender's stated deadline, which does not bind the recipient. It also sets out the internal decision deadline, often 5 business days before the stated one so there is time to draft and approve. Statutes of limitations, contractual cure periods and procedural requirements count as legal deadlines, and tight ones are flagged and calendared.

**Also in step 5, checking authorities.** If the demand cites law that needs verification and the configured research tool (Westlaw, CourtListener, Trellis, Descrybe or a firm platform) returns few or no results, the "No silent supplement" rule applies. Claude is instructed to report what was found and stop, without filling the gap from web search or model knowledge unless it has asked. The skill leaves the acceptance of lower-confidence sources to a lawyer.

**Step 6, writing the triage.** The output goes to:

```
~/.claude/plugins/config/claude-for-legal/litigation-legal/inbound/[slug]/triage.md
```

After a work-product header defined by the plugin config, the file covers the demand, facts alleged, legal basis cited, threats, portfolio cross-check, merit assessment, response options, deadlines and immediate actions.